Claude Platform's Pricing page is the complete price list for Claude. It includes the discount for batch requests and the rates for prompt caching. Cache read prices vary by model: a read costs 10% of the base input price on Claude Opus 4.8 ($0.50 per million tokens) and 5% on Claude Opus 5.6, so an estimate needs the rate of the model in use. The page is at https://platform.claude.com/docs/en/about-claude/pricing.